An engineering firm's agent runs long stress simulations through a blocking Python function. When an operator ends the job, shutdown seems to hang for a couple of minutes, and afterward the simulation is still using the CPU.

The cause lies in how a Python SDK worker for self-hosted Claude Managed Agents (beta) handles a stop. A worker, the process handling sessions on the firm's hosts, normally cancels a stopped session's in-flight tool calls. A Python SDK worker can't cancel a synchronous custom tool, meaning one defined with `@beta_tool`. It first waits up to 150 seconds in total for such calls to finish; the limit covers all of them together. After that, any unfinished tool is left running, and the worker posts an error result for its call. The firm should expect that delay, and should not read the error result as proof that the simulation ended.